Two marketing colleagues used Claude in similar ways last week. One started a fresh conversation, and the other continued a thread begun months ago. Their administrator, Tomás, is puzzled that the two appear differently in his usage data.

One possible reason is the rollout of a new session-counting rule in the Claude Enterprise Analytics API, announced on Nov 20, 2026. The rule reaches chats gradually, existing chats can switch later than new ones, and each chat keeps the old rule until it switches.

The months-old thread may therefore still follow the old rule, which counted a chat as a session after it moved into a Cowork cloud sandbox, including on later days. The fresh one may already follow the new rule, which counts a chat from Claude's first successful Bash command, file creation or file edit each UTC day until that day ends.